**One host at a time: finishing an MCP tunnel domain or ID fix**

Suppose a Claude Enterprise MCP tunnel runs on three Docker Compose hosts with a server certificate you supplied, and two of them received a corrected `.env` or a new token. Those two hosts are updated in sequence, not together, in the closing deployment step known as applying the change. Had the tunnel been deployed on Kubernetes, the same final step would take place in the cluster. These instructions reach research preview tunnels only on release 3.0.0 and newer.